**Can I filter `"summarized"` thinking blocks to build a status line for my Claude agent?** *I planned to keep the progress notes and throw away the reasoning.*

That filter has nothing to work with. When `thinking.display` is `"summarized"`, which needs no beta header, both reasoning blocks and progress update blocks hold summary text, and nothing tells a progress update from reasoning.

Let the Messages API do the separation. Set `display` to `"updates"` and send the beta header `thinking-display-updates-2026-08-18`:

```json
{"thinking": {"type": "adaptive", "display": "updates"}}
```

Reasoning blocks then come back empty and progress update blocks hold summary text, so the thinking text you receive is what belongs in the status line. The choice doesn't change what Claude generates or what you're billed.